**A colleague returns from leave and can't join**

A colleague was invited to a Claude Platform organization just before four weeks of leave, and on returning finds that the invitation no longer works. Four weeks is 28 days, which is past the limit of 21 days counted from when the invitation was issued. No setting would have kept it open longer, because the length can't be configured. This fixed three-week limit is the expiration period for organization invites.